List Code Artifacts is where to find the title for a `claude_artifact_published` activity from the Compliance API feed (GET `/v1/compliance/activities`) when the artifact is a Code Artifact, meaning its `claude_published_artifact_id` starts with `cart_`. Locate the artifact there, pick the `versions` entry whose `id` equals the activity's `claude_artifact_version_id`, and read its `name`. This works only while that version is retained and the artifact has not been deleted. A `name` identical to the version id means the title is no longer kept.